Customers of a survey-building product drag questions, sections and nested follow-ups onto a form, and the backend assembles a description of the answer fields from whatever they built. Some forms keep growing. The developer wants `claude-sonnet-5-6` to fill in those fields from interview transcripts and assumes that any form will work.

Structured outputs, a stable Claude API feature, fit the task: code builds a JSON schema at runtime and sends it in `output_config.format` with `"type": "json_schema"`, and Claude's response follows it. The assumption about growth is the weak point. Schemas used with structured outputs are subject to complexity limits, which are one part of the structured outputs schema rules, so the developer should compare the most elaborate generated schemas against those limits before release.

The generator should also set `additionalProperties` to `false` on every object it emits and leave out unsupported features, which return a 400 error.